For advertisers who want their conversion tracking audited or their conversion funnel diagnosed, a plugin on the Claude marketplace says it does this across three systems: the Meta Pixel, Tag Manager and Google Analytics (GA4). The offer is stated in the listing for the Adspirer Ads & Performance Marketing Agent, a paid media agent.